Thariq Shihipar's example prompt for the quiz pattern, in his July 6, 2026 field guide to Claude Fable 5, is: "I want to make sure I understand everything that's happened in this change. Give me an HTML report on the changes for me to read and understand with context, intuition, what was done, etc. and a quiz at the bottom on the changes that I must pass." The deliverable is one HTML report that explains first and tests afterward.